An engineering director reads a summary saying that all rows were merged and wonders whether to trust the number in the sentence. The gap inventory prompt in Anthropic's Claude Code Migration Kit does not accept a number told in prose. When parallel classifiers have written their separate shard files and the orchestrator has merged them into one gap inventory, the orchestrator must report a mechanical receipt: the `wc -l` output of the merged file, not a narrated total. The prompt explains the rule from experience: "Run 2's narrated total didn't reconcile; the count is the audit." If the director's report offers only a described total, the required receipt is missing, and the line count of the merged file is what to ask for.